Budgeting for a documentation-reading agent on a self-hosted Claude Managed Agents server has to include one additional model request per page fetched. The operator's inference provider charges for each such request, which means an agent that follows many links generates a matching number of extra charges. These requests come from `web_fetch`, the built-in web tool for reading pages, which is off until the operator turns on web tools.